**What does a table of past M&A deals look like in Anthropic's initiating-coverage skill?**

The valuation-methodologies reference of the initiating-coverage skill, part of the equity-research plugin in Anthropic's anthropics/financial-services repository, lays out a precedent transactions table: a list of acquisitions of similar companies, used to value a target. Each deal gets a row with eight columns: date, target, acquirer, deal value, EV/Revenue, EV/EBITDA, premium and rationale. EV is enterprise value. A median row at the bottom summarizes the two multiples and the premium. One illustrative row shows BuyerA acquiring CompX in Q1'24 for $5.0B, at 4.0x EV/Revenue and 14.0x EV/EBITDA, with a 35% premium and "Market consolidation" as the rationale. The example's median row reads 3.8x, 13.0x and 31%.